`--comment` is one of two additions needed to update a Claude Code GitHub Actions review workflow file, the file that has Claude review pull requests, if it was made before v2.1.229. Add `--comment` to the file's `prompt` line, matching the review example that Anthropic provides for Claude Code GitHub Actions. The second addition is the `claude_args` line from that same review example.